**How can I tell that Claude Code picked up the managed settings I pushed, before I roll them out to the whole company?**

Deploy to one machine first, then run the `/status` command in Claude Code on it:

```
/status
```

Look under Setting sources and confirm that the managed source is listed. On macOS an example entry is `Enterprise managed settings (plist)`, and on Windows an example is `Enterprise managed settings (HKLM)`. This single-machine check is what the README for the mobile device management (MDM) examples in `examples/mdm` of the anthropics/claude-code repository advises doing before deploying to a fleet. The README also warns that its templates are community-maintained and may be unsupported or incorrect.